An administrator at a publishing company set `forceLoginMethod` to `"console"` so that developers use Claude Console accounts with Claude Code. A developer now reports something odd: the choice to sign in without an API key was missing in her terminal at first, then appeared after a sign-in attempt failed.

Claude Code (v2.1.242 or later, which offers the keyless Console sign-in) behaves this way when three conditions hold: the user signs in from the terminal, the `forceLoginMethod` setting is `"console"`, and no settings file sets `forceLoginOrgUUID`. The keyless option is then hidden only until the user retries from the error screen after a failed sign-in.

To stop Claude Code offering it on managed machines, the administrator deploys `forceLoginOrgUUID`, set to the Console organization ID, in managed settings. Each developer first needs a role that can create API keys, or they can't sign in to Console at `/login`.